**Q: From what I can tell, screen shares in Zoom's Windows Meeting SDK Custom UI don't go into the video container with the participant tiles. They get their own window, don't they?**

They do. The partner-built Zoom plugin in the anthropics/knowledge-work-plugins repository describes the share render as a separate SDK child window for displaying screen shares. You create it from the Custom UI manager, passing your parent window and a rectangle, then attach a listener with `SetEvent` and keep it hidden until someone shares:

```cpp
pMgr->CreateShareRender(&pShareRender, hParentWnd, rc);
pShareRender->SetEvent(&shareListener);
pShareRender->Hide(); // Hidden until someone shares
```

In this code `pMgr` is the manager returned by `CreateCustomizedUIMgr`, and `hParentWnd` is the window your app owns. The share render has its own D3D surface, apart from the video container's.